To narrow a memory store listing to paths under `/notes/`, such as `/notes/todo.md`, while excluding `/notes-archive/todo.md`, a filter that matches whole path segments is needed. The `anthropic_beta_bedrock_memory` data source in the Anthropic Terraform provider supplies one as `path_prefix`, a field of `find_one_by`. A trailing `/` is mandatory, and omitting the field lists every memory in the store. Secrets and personally identifiable information must stay out of the value, since it becomes part of request URLs.

```hcl
data "anthropic_beta_bedrock_memory" "notes" {
  memory_store_id = "memstore_..."
  find_one_by = {
    path_prefix = "/notes/"
  }
}
```